The lead-triage skill belongs to the Small Business plugin that Anthropic publishes in the GitHub repository anthropics/knowledge-work-plugins. Its reference file of gotchas, `small-business/skills/lead-triage/reference/gotchas.md`, covers four pitfalls: a bare "pipeline" request that is ambiguous, stale engagement data that inflates lead scores, existing customers showing up in the lead list, and proposed calendar slots that collide with events already booked. Each pitfall comes with a reason it matters, a bad example and a good example.